Python code that reports a declined Claude request should cope with two gaps: the details object may be absent, and its explanation may be null. A conditional expression covers the first gap, and `or` with a default string covers the second. Here `response` is the result of `client.messages.create(...)` in the Claude Python SDK:

```python
if response.stop_reason == "refusal":
    details = response.stop_details
    explanation = details.explanation if details else None
    print(explanation or "This request was declined.")
else:
    for block in response.content:
        if block.type == "text":
            print(block.text)
```

Content is read only in the `else` branch, from blocks whose `type` is `"text"`. Together these lines form the standard pattern for handling a refusal.